**Right permissions, wrong place: an AWS KMS pitfall for CMEK**

Location matters as much as content when you let Anthropic's role use an AWS KMS key for customer-managed encryption keys (CMEK). Access set up through IAM rather than in the key policy does not pass verification, so put it into the key policy itself. While editing that policy, go through the workspaces the key is attached to and confirm that every one has its compartment ID listed in the `compartment_uuid` condition.